Changing the monthly spend limit for Claude Tag on-call (Team and Enterprise plans) outside setup is an Owner's task. Editing the Access bundle of connections, repositories, and skills, and setting per-channel access, are open to an Owner and also, on the Enterprise plan, to a Claude Tag admin, meaning a member whose custom role sets **Claude Tag Admin** to **Can manage**. Bundle edits are made in Give Claude access. To change the on-call itself later, the page to visit is `claude.ai/oncall`.